**Q: We shipped basic tool use with the Messages API last month and now odd things keep happening. Are these known problems, or did we build it wrong?**

Several problems commonly show up once basic tool use works. Claude picks the wrong tool. Your backend rejects a call. A spinner freezes in your interface. Input tokens grow with every tool result.

The Claude Academy course "Tool use with the Messages API" addresses these one at a time across eight main lessons, with the goal that you know which fix fits which problem. Its techniques include tool descriptions that say when to use each tool, strict tool use, parallel tool use, streaming, prompt caching, and programmatic tool calling. It assumes your code already completes the basic round trip of call, run, and result.